Collaborating with AI in a way that is effective, efficient, ethical, and safe is a skill that can be studied through a structured approach. The approach that Anthropic's Claude Academy uses is the 4D framework, made up of Delegation, Description, Discernment, and Diligence. A learner looking for the course that teaches it should choose "AI Fluency: Framework and foundations".